**Measuring classifier refusals in a Claude API application**

Safety classifiers are checks that run on Claude API requests and responses. When one declines a request, the Messages API returns a refusal: an HTTP 200 response whose `stop_reason` is `refusal`, with no answer or only part of one. Because the call succeeds at the HTTP level, error rates leave refusals out. A dashboard that tracks only failed calls can look healthy while users go unanswered.

Refusals therefore need their own counters. Record one event for each refusal, and a second event for each response served by a fallback model, meaning another model that received the same request after the first declined it. Alert on the difference between the two totals. That gap reflects refusals for which no fallback model supplied a response.

A growing gap can point to configuration drift. If fallback depends on a shared flag or a cached setting, that value can go stale and leave a request uncovered, and nothing raises an error. Setting fallback on the request itself avoids this failure.

Refusals also use up resources, which is a second reason to track them. A refusal that arrives partway through a response is billed, and certain refusal categories are billed even when the refusal comes before any output. Rate limits make no such distinction: each refused request counts against them, billed or not.

One kind of decline appears in neither counter. When a reply says no in ordinary text, without `stop_reason` set to `refusal`, it is not a classifier refusal, and it does not trigger fallback.